# How to set and apply the quality floor in a Claude cost search

When an eval guides a search for the cheapest acceptable combination of Claude model tier and effort level, every tested combination (a cell) passes or fails against a quality floor. The current passing leader is the incumbent, and its cost c* limits which cells are tried next. The noise bar is the score variation seen across repeats of one configuration.

1. **Write the floor down before round 1.** Record the number and the reason for it. The baseline's best repeat is one valid choice. Reading off the baseline mean after results are in is not. One measured migration deliberately registered a floor higher than the baseline mean: a single-repeat score at or slightly under the mean is as likely to be below baseline as level with it, so it cannot count as evidence of parity.
2. **Compare each cell's margin with the noise bar.** A narrow margin in either direction calls for another run.
3. **Rerun a narrow pass before promoting it.** Near the floor, promotion requires n >= 2. Leave c* unchanged until the second run is in.
4. **Rerun a narrow fail before moving on.** A miss that lies within the noise bar of the floor is re-tested before the walk shifts to higher effort because of it.

The two errors have unequal costs. A wrong fail moves the walk one cell to the right. A wrong pass fixes c* and can prune the cell that should have won, and the final confirmation run exposes the mistake only after those cells have been dropped. In one measured case, a winning configuration scored 11 of 20 on one repeat and 6 of 20 on a later run with nothing changed.